**Only want the final answer from a tool conversation in Go. Which method?**

Call `RunToCompletion()`. On the beta tool runner in Anthropic's Go SDK, it is the method for simple one-shot usage: it runs until Claude produces a final response and returns a `*BetaMessage`.

```go
message, err := runner.RunToCompletion(context.Background())
if err != nil {
    log.Fatal(err)
}
for _, block := range message.Content {
    switch block := block.AsAny().(type) {
    case anthropic.BetaTextBlock:
        fmt.Println(block.Text)
    }
}
```

Here `runner` comes from `client.Beta.Messages.NewToolRunner`. Note the Beta-namespace type: `BetaTextBlock`, not `TextBlock`.

If you later care about the intermediate turns, the same runner offers two finer controls. `All()` is an iterator for processing every message in the conversation, and `NextMessage()` moves the run forward step by step.